**My cancel call on a Message Batch went through, but the canceled count is zero. Is that a bug in the Claude API?**

A zero is a possible, legitimate outcome. Canceling a batch in the Claude Message Batches API may not result in any canceled requests if those requests were non-interruptible. After you call `POST /v1/messages/batches/{message_batch_id}/cancel`, the batch enters the `canceling` state, and the system may let in-progress, non-interruptible requests finish before the cancellation is finalized. If your requests fell into that group, they can all complete, leaving `canceled` in `request_counts` at 0.

Initiating a cancel therefore carries no guarantee that any particular request gets stopped. Check the individual results within the batch to see what happened to each request.